# Briefing: How the Zoom Plugin's Windows Video SDK Skill Is Organized

**What it is.** `video-sdk/windows` is a skill in the partner-built Zoom plugin for Claude, kept in the GitHub repository anthropics/knowledge-work-plugins. It supports C++ development with the Zoom Video SDK for Windows.

**Where material lives.** Four folders divide the documentation.

- `concepts/` covers the SDK architecture pattern, the 5-level singleton hierarchy, and the choice between Canvas (SDK-rendered) and raw data (self-rendered) video.
- `examples/` holds working code for session join, video rendering, screen share subscription, YUV420 and PCM capture, virtual camera and mic, cloud recording, the command channel, transcription, and Win32, WinForms and WPF integration with C++/CLI wrapper patterns.
- `troubleshooting/` addresses the Windows message loop, build errors and common issues.
- `references/` documents the API hierarchy and error codes, the delegate (callback) methods, and the official samples.

**Recommended sequence.** The skill's path for newcomers moves between these folders. A reader begins with the overview and the architecture pattern, then clears build errors tied to SDK header dependencies and include order. JWT authentication and session join come next, followed by the Windows message loop fix for callback problems. Video implementation, comparing the Canvas API with the Raw Data Pipe, comes after that, and the diagnostic checklist and error code tables close the path.

**A warning for the video step.** Timing affects video subscription. The skill reports that a video subscribe call returns error 2 when it is made too early, and its remedy is to subscribe inside the `onUserVideoStatusChanged` callback. The relevant guide is `examples/video-rendering.md`, the same file that the newcomer path assigns for implementing video.